# A Zoom UI Toolkit session from load to teardown

The UI Toolkit preflight runbook in the partner-built Zoom plugin (repository anthropics/knowledge-work-plugins) lists checks for the Zoom UI Toolkit, the low-code prebuilt Video SDK UI. Several of those checks can be laid along the life of one session.

**At load.** In an SSR framework, meaning one that does server-side rendering, the toolkit should be loaded client-side. The toolkit CSS must be loaded as well.

**Before joining.** The first of the runbook's three quick probes applies here: the token endpoint should return a JSON token. The config then needs `videoSDKJWT` (the Video SDK JWT), `sessionName` and `userName`, all three present. This is also the point to verify that the enabled features match the UI behavior the app expects.

**At join.** The second probe is passed when `joinSession` succeeds and session events fire. Both parts are stated in the probe, so a successful call with no events does not satisfy it.

**At teardown.** The runbook says to call `closeSession`/`destroy`, and gives the reason: doing so avoids stale UI state. For SSR frameworks it adds that the toolkit should be cleaned up on unmount.

**After closing.** The third probe looks at the result of that cleanup. Closing the session should clean up the container without errors.